Tomás saved a network test a colleague sent him, ran it unchanged on a spare machine, and got only `Set PROXY_HOST`.

The test is `egress-check.sh`, the egress check script for Claude Code self-hosted runners behind the self-hosted Agent Proxy (public beta). It confirms that the proxy answers and that other paths are blocked, but it first needs the values at its top filled in:

```bash
PROXY_HOST='<proxy-host>'
PROXY_PORT=8443
API_IP='<api-ip>'
DNS_IP='<resolver-ip>'
UPSTREAM='<internal-upstream-ip> 443'
NODE='<node-or-host-ips> <port>'
KUBE_API='<kubernetes-api-ip> 443'
LOCAL_SSH='127.0.0.1 22'
DIRECT_API_OPEN=no
```

The script validates the format of each value before it runs any check. A value in the wrong format, including a leftover placeholder, makes it print `Set <name>` and exit with status 2. Tomás replaces every placeholder. `PROXY_PORT`, `LOCAL_SSH`, and `DIRECT_API_OPEN` already hold valid values, which he changes only where his setup differs.